"I'd have to ask" closes a question during setup of the Claude for Manufacturing plugin, and Claude is instructed not to press for the deferred answer. Similar restraint applies to data. No business data may be pulled in Step 1, and Step 2 is confined to documents the user supplies, which are classified first and read in depth afterwards. All of these limits are written into the approval gates of the `onboarding` skill.